Up to a day can pass between attaching your own encryption key to a busy Claude Platform workspace and that key taking effect. The delay applies to workspaces that already handle requests. A key of this kind, kept in your key management service, is a customer-managed key (CMEK). Organizations that attach nothing still have encrypted data, because Anthropic uses an Anthropic-managed key in that case. Decide carefully before attaching, since the step is permanent and it disables certain features.